**Stuck after one declined message in a thread**

An application talking to `claude-opus-5` over the Claude API sees one message declined, and from then on each new message is declined too, however ordinary it is. The model goes on refusing as long as the declined turn is in the conversation. The recovery depends on how the conversation is held. When it lives in a message thread, the way out is to begin a new message thread and carry on there.